**Q: So I'd like to grab the actual frames and sound out of a Zoom Video SDK session on Windows, and maybe push my own generated video back in too. What formats am I dealing with, and is sending even possible?**

Both directions are supported, according to the Zoom plugin's video-sdk/windows skill. When you capture raw media with the Zoom Video SDK for Windows, video arrives as YUV420 frames and audio arrives as PCM. For sending, you can inject custom video or audio into the session, acting as a virtual camera or a virtual microphone, through what the skill calls the external source pattern. Its examples are `raw-video-capture.md` and `raw-audio-capture.md` for capture, and `send-raw-video.md` and `send-raw-audio.md` for injection.